In the week before Valentine's Day, a greeting-card site writes far more personalized verses than in any normal week. Its developer calls Claude through Amazon Bedrock and wants the best chance that a request gets served, without paying extra for it. Nothing ties the verses to a particular location.

The Global endpoint type of Claude in Amazon Bedrock (the `bedrock-mantle` endpoint) fits. Global routes each request dynamically across all available AWS regions for maximum availability, and it has no pricing premium.

The other type is Regional, which resolves to the single AWS region that you name. It exists for data-residency requirements and costs 10 percent more than Global. The card site has no such requirement, so Regional would raise its bill and give up the routing across regions. The developer should first confirm that the chosen model supports Global, as Claude Sonnet 5 and Claude Haiku 4.5 do.